# Quiz: accepted or rejected by the Compliance API?

Predict how the Claude Compliance API handles each case, then check the answers. A rejection here always means a 400 `invalid_request_error`.

1. `GET /v1/compliance/apps/sessions/local` (the list of sessions that run on users' machines) receives `created_at.gte` and `created_at.lte`, both `2024-03-01T00:00:00Z`.
2. The same call swaps `created_at.lte` for `created_at.lt` and keeps the values.
3. A Safety Cases API request filters with `updated_at[gte]`.
4. One list endpoint replies `limit: Input should be less than or equal to 1000`. May the client adopt 1000 as the ceiling everywhere?
5. A request sends `anthropic-version` with an empty value.
6. A call to the Security posture endpoint has no `anthropic-version` header.

**Answers**

1. The bounds are valid. This inclusive pair is the only combination in which the two values may be equal.
2. Rejected, with `created_at.lt must be strictly after created_at.gte.` Supply a later upper bound or remove one bound.
3. The spelling is correct. Brackets are how the Safety Cases API writes range filters. The other Compliance API endpoints use a dot, as in `created_at.gte`, and refuse the bracket form. Array filters such as `activity_types[]` are a separate convention and end in `[]`.
4. No. Each list endpoint has its own `limit` range, and the figure in the message is the maximum of the endpoint that answered.
5. Rejected by every endpoint, as is any version that is not available. The message repeats whatever was sent.
6. Rejected, with `anthropic-version: header is required`. Only some endpoints return that message for an absent header, so success elsewhere proves nothing. Send an available version on all requests.